Jonah teaches guitar online and has recorded a long bonus lesson. He would like viewers to leave an address before they watch it, yet he is unsure how much to show freely and how much to hold back.

The `content-gate-popups` skill in the Email List Growth - Automations.app plugin is made for this decision. According to the plugin's Claude marketplace listing, the skill plans and sets up email capture content gate popups and content lockers for a resource, video or bonus page. A content gate or locker keeps material closed until the visitor submits an email address.

Part of the skill's job is deciding what stays public and what unlocks after submission, which is Jonah's exact question about his lesson. He gets the skill by installing the plugin with the listing's "Add to Claude" button.